**My repo is checked out directly in my home folder. I ran `claude` there first, as usual, but `claude ultrareview` still fails on trust. What am I missing?**

The home directory is a special case. Claude Code never saves trust for it, so running `claude` there beforehand can't help. You'll see `Error: Workspace not trusted. <folder> is your home directory`, with exit code 1 and no review started.

One option is to run `claude ultrareview` from a project directory, after running `claude` there once to accept the workspace trust dialog. The other, on v2.1.309 or later, trusts the folder for this run only:

```bash
claude ultrareview --trust-workspace
```

Reserve that flag for code you trust, since git and Claude Code can then run programs named in the folder's git configuration and project settings.